**Comparing context windows of candidate models from PHP**

Before choosing a model for long inputs, a developer may want the context window of each candidate printed next to its ID. The Claude API PHP SDK fetches a single model by ID with `$client->models->retrieve($id)`, so a loop over the candidate IDs makes one call per model. The field to read on each result is named `maxInputTokens`.

```php
foreach ($candidateIds as $id) {
    $model = $client->models->retrieve($id);
    echo $id, ': ', $model->maxInputTokens, "\n";
}
```